After a reorganization, a sports-highlights captioning service wants its Google Cloud Storage bucket for Claude workspace data encrypted with a different key. The bucket is customer-owned storage under Enterprise Frontier Safeguards (EFS, in beta), and an engineer has already picked a new bucket name and made an empty directory.

Order matters here. Using another key for an EFS Google Cloud Storage bucket begins with contacting your Anthropic account team. Do that before you register a new bucket with a new name and apply a new setup file from a new empty folder. The same applies when the default key was changed and you can't set the original back.

Editing the existing bucket's default key isn't a shortcut, because Anthropic checks on each attach that the default key is still the one from activation.